A food truck operator has linked his card reader but no accounting software, and he asks Claude to finish the month anyway. The close-month skill in Anthropic's small-business plugin tells Claude to stop when no ledger (MYOB, NetSuite, QuickBooks, Xero, or Zoho Books) is reachable, say what is missing by category, and offer the CSV path from the month-end-prep skill rather than produce a partial packet. Its reason is that "Reconciliation without a ledger is not a close." The opposite case has a rule too. A translation agency midway through switching accounting systems might have both QuickBooks and Xero connected. The skill then tells Claude to ask which ledger holds the books being closed and to name that ledger in the close packet.